A Zoom webhook request with a bad signature gets a 401 response reading "Unauthorized", while one that passes is dispatched by a switch on its `event` field and answered with 200 "OK". The secret for the signature check comes from an environment variable:

```javascript
const WEBHOOK_SECRET = process.env.ZOOM_WEBHOOK_SECRET;

if (!verifyWebhookSignature(req, WEBHOOK_SECRET)) {
  return res.status(401).send('Unauthorized');
}
```

This behavior belongs to the Express handler example in the webhooks skill of the partner-built Zoom plugin, found in Anthropic's knowledge-work-plugins GitHub repository.